If a Claude Code rule is blocking more than it should, it can be softened or narrowed. Softening means editing the rule file's frontmatter from

```markdown
action: block
```

to

```markdown
action: warn
```

Narrowing means making the regex in the rule's pattern more specific. The edit applies from the next tool use onward. Both remedies are the troubleshooting advice for overly strict blocking in hookify, the plugin in Anthropic's claude-plugins-official repository, as set out for its `/hookify` command.